Elena rewrote the wording of her repository's risk question in a branch, opened a pull request, and expected the new wording to judge that same pull request. The rating followed the old text. Claude Approvals (public beta for Team and Enterprise plans) always runs the default branch's copy of a custom classifier's definition and prompt, which live in `def.yml` and, for a long prompt, `prompt.md` under `.claude/classifiers/<name>/`. A pull request's own copy doesn't run, so a contributor's edit to the question has no effect on how that pull request is rated. The files in the classifier's folder are also protected files in Claude Approvals.

Elena's wording counts once it is on the default branch. To check its answers before merging, she can test the classifier on past pull requests.